An assistant that tidies a marketing team's project tracker connects to it through an MCP server, and one of its scripts needs an API key for another service. The developer has written a timer to renew the tracker credentials and pastes the key into the opening message.

Claude Managed Agents handles both through vaults, which a session refers to by ID. The optional `vault_ids` array on session creation takes IDs that begin with `vlt_`. A vault supplies MCP credentials with auto-refresh, which does the job of the home-made timer. It also supplies `environment_variable` secrets that are substituted at egress, meaning as traffic leaves, which replaces pasting the key. In the TypeScript SDK, with `vaultId` holding a `vlt_` ID:

```ts
const session = await client.beta.sessions.create({
  agent: agent.id,
  environment_id: environmentId,
  vault_ids: [vaultId],
});
```

The field belongs in the create call. It is create-only, and a session update request that sets `vault_ids` is rejected.